The CMS Coverage connector gives Claude access to Medicare Part B coverage policies in the CMS Medicare Coverage Database. An individual Claude user sets it up in three steps:

1. Navigate to Settings > Connectors.
2. Find "CMS Coverage".
3. Click "Connect".

Connecting means agreeing to abide by any applicable third-party license agreements that govern the returned data.